At a plant nursery's online shop, where Claude answers gardening questions, the IT contractor sees that a security sign-off ended on its own. He assumes its calendar date ran out and plans to enter a new one without looking further.

That reading is wrong. In Security posture on Claude Platform, a `lapsed` activity means that an attestation ended automatically because the control's check result or its current value differs from the one the attestation was saved on. It does not mean that the end date (`review_date`) passed. The right response is to review the control that the activity names.

This rule finds such activities among the Compliance API Activity Feed records stored in a SIEM (security information and event management system):

```sql
type == "org_security_control_attestation_updated"
AND action == "lapsed"
```

A `lapsed` activity can come late, so run the rule by `stored_at`, the time of storage.